A `Variant` needs nothing beyond its `id` in a hillclimb/v2 `state.json`. The object stands for one version compared in an eval, and both entries below are complete:

```json
[{ "id": "baseline" }, { "id": "v1" }]
```

Optional additions include `label` and `description`, both strings, and `target`, which takes one of four values: `"system_prompt"`, `"skill"`, `"tools"` or `"code"`.